Prefixes tell apart the two references used when Claude's code calls a tool on the Claude API, a feature named programmatic tool calling that requires `code_execution_20260120` or later. A value starting with `srvtoolu_` points to the code execution call and appears on the closing `code_execution_tool_result`. A value starting with `toolu_` points to the programmatic `tool_use` block and is the one an application copies into its `tool_result`. Both blocks store their reference in a field called `tool_use_id`.